A rendering tool that normally returns an image needs a different output path for failures in the Claude Messages API. Once its `tool_result` is marked as failed, through `status: "failed"` on an async tool call or through `is_error: true`, every block in `content` has to be text. A partly rendered image can't ride along, and neither can a block of any other non-text type. Describe the problem in words instead. A request that ignores this limit is turned away before Claude is called, with the 400 error ``all content must be type `text` if `is_error` is true``.